After each reply, the maker of a 3D printing failure diagnoser wants to print two things: whether Claude reasoned on this turn, and which earlier reasoning was thrown away.

The Claude API exposes both on a beta Messages response. Call the Python SDK's beta method with the `thinking-binding-controls-2026-08-01` beta and `"drop_block"`, which drops thinking blocks that fail the prefix check (content before them changed) instead of returning an error. The setting needs `type` set to `"adaptive"`.

```python
response = client.beta.messages.create(
    model="claude-opus-5-6",
    max_tokens=16000,
    thinking={
        "type": "adaptive",
        "block_binding": {"prefix_mismatch_behavior": "drop_block"},
    },
    messages=messages,
    betas=["thinking-binding-controls-2026-08-01"],
)
thinking_blocks = sum(block.type == "thinking" for block in response.content)
entries = response.input_transformations or []
print(thinking_blocks, len(entries))
for entry in entries:
    if entry.type == "thinking_dropped":
        print(entry.path, entry.reason)
```

The first number counts new thinking blocks in this response. Each entry's `path` gives the dropped block's place as it was sent, such as `messages.1.content.0`, and `reason` says why, such as `prefix_binding_mismatch`.